**I figured batch and real-time Claude calls pause at exactly the same point in a long tool-using turn, since they share the same loop. Is that right?**

The loop is the same, but the pause point can differ. The Message Batches API runs the same server-side agentic loop as the synchronous Messages API, the cycle in which server tools such as web search or code execution are used within one turn. A batch request has no open connection to maintain, so its loop can run more iterations in a turn than a synchronous request before it returns `stop_reason: "pause_turn"`.

Batches can still pause. A batch result with `pause_turn` is an incomplete turn, so your code needs to detect that stop reason and continue the turn.